The Transcripts tab of the claude-api skill's full eval report viewer shows each example's trace. A correctly written trace displays the system prompt as a collapsible card, user and assistant turns as distinct bubbles, and tool calls and results as cards of their own. One giant blob, missing turns, or `{"type": "tool_use", ...}` rendered literally means the eval runner's trace writer is emitting the wrong format.